A mobile app studio's founder still keeps an early library under his own GitHub username. A developer tries to give Claude in Slack access to it alongside the company's projects, and the update is refused.

For Claude Tag Bundle repositories in the Claude Tag API (beta, Claude Enterprise organizations only), each added entry must be in a connected GitHub organization. A personal account doesn't count as one. A suspended GitHub App installation doesn't count either, which is worth checking when a company organization is refused.

The library would need to live in a connected GitHub organization. Even then, coverage matters: on github.com and on a GitHub Enterprise host alike, the GitHub App reaches the repositories that its installation covers. An added entry naming one repository needs the app to reach that repository, so the installation must include the library.